A property management firm tested its tenant chatbot with a dozen casual questions, and it seemed fine. After launch, it stumbled whenever a tenant switched from asking about lease terms to requesting a repair, a case nobody had tried.

Customer support chat is really several tasks wrapped in a single interaction, ranging from question answering to information retrieval to taking action on requests. Before building such a chatbot with Claude on Claude Platform, break the ideal customer interaction into every task Claude should be able to perform. Doing so ensures Claude can be prompted and evaluated for each task, and it shows the range of interactions that test cases need to cover. An interaction flowchart sometimes helps: it maps the possible inflection points where a conversation turns depending on the user's request, such as the tenant's move from lease questions to repairs.